**Can the server use its secret prefix? Finding out with the server stopped**

An operator who has just pointed self-hosted Claude Managed Agents at a secret manager needs to know whether the server can create, read and delete secrets under its reserved name prefix. The answer doesn't require a running server, because one subcommand performs those three operations on a throwaway test secret and leaves the server unstarted. It belongs ahead of the first start, and it should be repeated whenever a policy is edited. That subcommand is `cma-server validate-store`.